Two teammates at a podcast studio each built a guest research tool on Claude. One tool calls the Messages API, and the other runs on Managed Agents. Both must stay away from the same gossip sites, and the pair assumed they would have to learn two different vocabularies.

They need only one. Web domain restrictions use the same field names in both APIs: `allowed_domains` for the only hosts a tool can reach, and `blocked_domains` for hosts it can never reach. The location is what changes:

- **Messages API:** the field goes on the `web_search` or `web_fetch` tool in the request.
- **Managed Agents (Beta, header `managed-agents-2026-04-01`):** the field goes on the `web_search` and `web_fetch` entries of the agent toolset.

Before sharing one gossip list, they should check it against the Managed Agents rules: at most 64 domains per list, ASCII only, and no paths in `web_fetch` domains.